**Isn't run-to-run noise just a footnote for the report? I don't see it changing any decision in a Claude API latency comparison.**

It changes several. In a measured latency search (many latency changes to a Claude API workload weighed on an eval), noise is the gap between two side-by-side runs of your unchanged setup, and it enters the rules in three places:

- **Quality:** a point estimate within the noise of the quality bar gets another pass before it is called either way.
- **Cost:** a cost per task within the noise of the cost limit counts as within the limit.
- **Screening:** the margin under the quality bar that drops a configuration from the quick first pass can be, for example, the quality noise plus a few points.